Wen administers an internal tools portal and needs three things: a full list of Model Context Protocol (MCP) servers, the release history of one server, and the newest release of a server without looking up its number.

The MCP Registry REST API, currently in preview at `https://registry.modelcontextprotocol.io`, has one endpoint for each need:

- `GET /v0.1/servers` returns the list of all servers. Aggregators, the downstream services that copy registry data, will most likely scrape this one.
- `GET /v0.1/servers/{serverName}/versions` returns every version of one server.
- `GET /v0.1/servers/{serverName}/versions/{version}` returns a single version. The special value `latest` selects the most recent one.

For the newest release, with the server name URL-encoded as path parameters require, Wen runs:

```bash
curl "https://registry.modelcontextprotocol.io/v0.1/servers/io.modelcontextprotocol%2Feverything/versions/latest"
```